**Claude Code just showed me a list of phases and wants me to approve a "workflow". What are my choices here?**

That is the approval prompt for a dynamic workflow, a JavaScript script that orchestrates many subagents in the background. In the Claude Code CLI it lists the planned phases and these options:

- **Yes, run it** starts the run.
- **Yes, and don't ask again for `<name>` in `<path>`** starts it and skips the prompt for that workflow in this project afterward. It is offered for bundled, saved, or plugin workflows run by name.
- **View raw script** lets you read the script before deciding.
- **No** cancels.

Press `Ctrl+G` to open the script in your editor. With **Yes, run it** or **No** selected, `Tab` adds a comment to your answer.